# Briefing: The Time Cost of the feature-dev Plugin

**Subject.** The Feature Development Plugin (`feature-dev`), one of Anthropic's plugins in the `claude-plugins-official` repository, guides Claude Code users through seven phases of feature work instead of jumping straight into code. This briefing covers what its README says about the time involved.

**Where time goes.** In Phase 2, Codebase Exploration, the `/feature-dev` workflow launches 2-3 `code-explorer` agents, which analyze existing features by tracing execution paths. In Phase 4 the `code-architect` agent designs the feature's architecture. The README's troubleshooting guide acknowledges that these exploration and architecture agents can be slow and calls this normal when the codebase is large. It notes that agents run in parallel when possible.

**What the wait returns.** The README's position is that the thoroughness pays off in better understanding. It goes further in its tips, which list learning as a use of the plugin: the exploration phase teaches developers about their own codebase. In the README's sample Phase 2 output, the findings name similar features and list key files with line references, such as `src/auth/AuthService.ts:45`.

**Where the plugin is the wrong tool.** Four kinds of work appear under "Don't use for" in the README. Urgent hotfixes are one. The others are single-line bug fixes, trivial changes, and tasks that are simple and well defined.

**Summary for teams.** By the README's account, slow agents on a large codebase are expected behavior, the exploration results double as a way to learn the code, and small or urgent fixes should be handled without `/feature-dev`.